**Dragging between two points in the Claude browser toolset**

A press, drag and release can be carried out as one action in the Claude Messages API browser toolset, provided both the start and the end are viewport coordinates rather than element references. The starting point is the `from` field and the ending point is the `target` field, each a `BrowserCoordinateTarget`. The action is called `left_click_drag`, with this input shape:

```
BrowserLeftClickDragInput
  from: BrowserCoordinateTarget
  target: BrowserCoordinateTarget
  tab_id: optional string or null
```